**Can I reuse "Link your Claude account" for the billing button?**

*We already show that label for sign-in, and I figured the Linked billing button could pick from the same list of phrases. Correct?*

No, that list is for sign-in. In Claude Platform OAuth, now in beta, the Linked billing button has one phrase: **Link your Claude organization**. The choice of six phrases applies to the sign-in button, and "Link your Claude account" and "Link your Claude identity" are among those six, along with "Sign in with Claude", "Sign up with Claude", "Continue with Claude", and "Log in with Claude". The last word is what to check: "organization" marks Linked billing. Since the two buttons share one design, their wording is the visible difference between them.